Adverse event research across FAERS, VAERS and MAUDE, together with vaccine adverse events, drug and device recalls and post-market surveillance, makes up the drug safety and pharmacovigilance coverage of a free Claude marketplace plugin. The plugin is Arca Life Sciences, titled Arca FDA, Trials & PubMed on its listing. Its access is read-only and limited to records that Arca mirrors.